**New admin here. I see separate mentions of Allow Chat, Advanced file analysis and Allow tasks. Is there one switch for all of that now?**

There is. Claude Desktop on 3P (third-party deployments) has had the enum key `desktopHome` ("Desktop home") since version 1.52386.0. It controls Unified Claude, which shows chats and tasks in one view, and it replaces those three settings.

It takes two values. `standard` turns Unified Claude on, and it is also what the app reads when the key is unset. `off` turns it off, which leaves only Code, or nothing at all where Code is off. Code has its own switch: `isClaudeCodeForDesktopEnabled` still decides whether it is available, whichever value `desktopHome` holds.